**Hi! I keep reading that server-side compaction is the simpler route, so is there any point to the SDK version? I'd love to spend less on summaries.**

There is, and cost is one of the two cases. The Claude Cookbook's compaction recipe (published November 24, 2025) says SDK-based compaction, done with the `compaction_control` parameter in the Anthropic Python SDK, is useful when you want a different, cheaper model to do the summarization. It is also useful when your agent runs on an older model. In SDK-based compaction, the SDK compresses the conversation history into a summary once token usage exceeds a threshold you configure. Server-side compaction is what the recipe recommends for Opus 4.6, since it manages context automatically with no SDK-level configuration.